A real-estate listings company runs two Claude Platform workspaces, one for its description writer and one for its buyer chat. A developer wants both encrypted with the company's own AWS KMS key. She expects a single switch for the whole organization, and she isn't an admin.

The feature is a customer-managed key (CMEK), where Anthropic encrypts data with a key held in your own key management service. Two details change her plan. First, the key is attached per workspace: in the Claude Console, it has to be attached to each workspace that uses it, so this company does it twice. Second, attaching keys requires the Organization Admin role. She asks a colleague who is an Organization Admin to attach the key to the description writer's workspace and then to the buyer chat's workspace. The organization must already have access to customer-managed keys.